`rbac_group_order`, in the Claude API's Claude Code Managed Settings API, keeps an RBAC Group's settings even after that group has been deleted. Those leftover Claude Code managed settings match no member. A group in this state shows `deleted` as the `type` of its `rbac_group_status` field, meaning it is no longer one of the organization's RBAC Groups. The API is in beta and available to Claude Enterprise organizations only.